**We denied WebFetch in Claude Code's permissions, so Claude can't reach the internet at all now, right?**

Not quite. A deny rule on WebFetch works at the tool level, and it doesn't prevent a shell command from reaching the network. The `sandbox` setting covers that gap. Inside the sandbox, a shell command has no direct route out, and every connection is checked against `sandbox.network.allowedDomains`:

```json
{
  "sandbox": {
    "enabled": true,
    "network": {
      "allowedDomains": ["git.internal.example.com", "registry.npmjs.org"],
      "allowManagedDomainsOnly": true
    }
  }
}
```

In managed settings, the admin-deployed Claude Code settings, `allowManagedDomainsOnly` makes the list strict so that unlisted hosts are refused; `allowedDomains` alone only skips the approval prompt for listed hosts. The sandbox applies only to shell commands that Claude runs, so hooks and local MCP servers fall outside it.